A Claude Tag Bundle's repository lists, one for write access and one for read-only access, set GitHub repositories that Claude can work with from Slack, and they can't be locked. The Claude Tag API (beta, for Claude Enterprise organizations only) can read and replace the lists, but people can also edit them in claude.ai. That stays true even when the organization limits manual changes, so a list set through the API can be altered by hand afterward.